**Worked example: a new author's first tasks in Content Studio**

Suppose a colleague who has never used TechWolf's Content Studio plugin wants to start publishing and arrives with a PDF report and two article links. The steps below match each need to a skill, using the descriptions in the plugin's Claude marketplace listing.

1. **Get oriented.** The author does not yet know which skill does what. The `content-studio` skill is the plugin's entry point, there to explain the workflow, help select the right content skill, or begin setup for a new author or repository.

2. **Create the studio.** Setting one up for a person is the job of `setup-content-studio`. It copies the plugin template and, through interactive discovery, fits it to this author's voice, themes and content types.

3. **Mine the material for ideas.** The PDF and the links are external inputs of the kind `brainstorm-linkedin` expects. That skill generates LinkedIn post ideas from files, URLs and research that the user provides. It stops at ideas, since its description rules out writing or developing drafts.

4. **Write something longer.** The author decides one topic deserves a blog post. That request belongs to `write-blog-post`, which covers writing, drafting, developing ideas into drafts and editing for blog content. Its posts run 800-1200 words, have section structure, and are longer-form than LinkedIn posts.